Claude Tag in Slack is the feature that lets people tag Claude in a Slack channel it has been added to and hand it work. The feature went through a public beta first, and Anthropic's changelog then announced it as generally available. That release covers two account types, the Team plan and the Enterprise plan.